Marisol's colleagues rarely read long reports, so each week the customer success manager trims her full metrics write-up to a few lines, switches to the team chat and pastes them in. She already uses Claude in Chrome to gather the numbers from her dashboards, and this last step is still manual.

The extension can take over that step too. Once a metrics summary is ready, Claude in Chrome can be asked to reformat it and post it directly to a team channel in Slack. After checking the summary, Marisol continues the conversation:

```
This looks good. Can you turn it into a few bullet points and post it
to #product-weekly in Slack? Just the highlights and anything that
changed significantly.
```

Her prompt gives the format, the channel and what to keep.